Image size limits for Claude API computer use screenshots are split by model generation. Claude Opus 4.7 and later models allow a long edge of up to 2,576 pixels and a total of 4,784 visual tokens, which is approximately 3.75 megapixels; every model that supports `computer_toolset_20260801` is in this group. Earlier models, such as Claude Opus 4.6, allow up to 1,568 pixels on the long edge and approximately 1.15 megapixels in total. Visual tokens are computed as `⌈width / 28⌉ × ⌈height / 28⌉`.